**Q: I mentioned @Claude in a Slack channel and got "Claude isn't available for organizations with restricted compliance settings." Other things I try fail with nearly the same wording. One problem or several?**

One. That sentence is the reply Claude Tag gives to a channel mention when the Claude organization has a restricted compliance configuration, such as Zero Data Retention (ZDR). Other Claude Tag actions in the same organization return similar messages that end with "not available for organizations with restricted compliance settings." They share that cause. In a channel, the message concerns the organization that the Slack workspace is paired to, and if that is the intended organization, no setting lifts the restriction.